**Seeing cost per Claude Managed Agents agent**

An organization that runs several Claude Managed Agents agents can break its spend out by the agent whose session caused it. Usage that did not happen inside a managed session belongs to no agent and shows null in this breakdown. The dimension that provides the view is `agent_id`, which must be listed in `group_by[]` on the Claude API's Get Cost By Dimension endpoint (`GET /v1/organizations/analytics/cost`), currently in beta.